`marketplace_created` marks the moment when a first upload creates a Claude Enterprise organization's library marketplace. Two sibling events on the Compliance API Activity Feed follow marketplaces afterward. `marketplace_updated` has two triggers: a change to the marketplace's default installation setting, and a synchronization that an administrator or owner starts in claude.ai. `marketplace_deleted` is emitted once when a marketplace is deleted in claude.ai together with its plugins, and no per-plugin events accompany it.